**Q: I'm about to follow the Claude Cookbook moderation filter example in Python. What do I install, and which model is it set up for?**

You need the `anthropic` package, Anthropic's Python SDK. The recipe "Building a moderation filter with Claude" (published March 3, 2024) begins with this setup:

```python
%pip install anthropic
```

```python
from anthropic import Anthropic

client = Anthropic()
MODEL_NAME = "claude-haiku-5-5"
```

The first line installs the SDK. The import brings in the `Anthropic` class, and `client = Anthropic()` creates the client object that later sends each moderation request to the Claude API. The model is `claude-haiku-5-5`, stored in the `MODEL_NAME` constant so that the API calls in the recipe can pass `model=MODEL_NAME` when they classify a comment as ALLOW or BLOCK.